`tokio`, added with the `macros` and `rt-multi-thread` features, is the second dependency in the setup for Anthropic's beta Rust SDK for the Claude API. It provides the async runtime, which matters because the SDK exposes only an async interface. The first dependency is the `anthropic` crate itself.

```bash
cargo add anthropic
cargo add tokio --features macros,rt-multi-thread
```

The machine that builds the project also has to provide Rust 1.94.1 or later and a C compiler.